**Is a gap in our stored Security posture activities always our pipeline's fault?**

*We found a control with an attestation on the endpoint and nothing for it in the SIEM. My team is blaming the ingestion job.*

The job may be innocent. The Compliance API's Activity Feed does not record every change, so a Security posture attestation can be older than the first activity that the feed has for that security control. There are also rare cases in which a change has no activity at all, so nothing ever existed for your job to collect. Late delivery is a third possibility: the feed can deliver an activity late, and it may still arrive. A daily comparison of stored activities with the endpoint's current results is how such gaps come to light.